The bedrock-runtime variant of Amazon Bedrock has twelve Claude models that support mid-conversation system messages (`role: "system"` entries in the Messages API `messages` array), and only through InvokeModel, not Converse. By family, they are:

- Fable: Claude Fable 5.2, Claude Fable 5.1, Claude Fable 5
- Mythos: Claude Mythos 5.2, Claude Mythos 5.1
- Opus: Claude Opus 5.6, Claude Opus 5.5, Claude Opus 5, Claude Opus 4.8
- Sonnet: Claude Sonnet 5.6, Claude Sonnet 5.5
- Haiku: Claude Haiku 5.5

Claude Mythos 5 is absent from this list.